"We shipped the fix on Tuesday, so why are the subtitles still too long?" The question came from a video-course team whose captioning agent runs on Claude Managed Agents (beta). The developer had shortened the line limit in the system prompt with `agents.update()`, and test sessions showed the shorter lines. The nightly job did not.

The cause was a pinned version. An update that changes an agent creates a new version under the same agent ID, and only new sessions that don't pin a version move to it. The nightly job's code named a specific version when it created sessions, so it went on using the old prompt. The fix is to edit that pinned version in the code so that it names the new one. After any such update, searching the codebase for pinned versions of the agent catches the stragglers.